**Worked example: diagnosing faulty formulas in a DCF**

Suppose a draft discounted cash flow (DCF) workbook contains the formulas below. Each one is a mistake that the dcf-model skill in Anthropic's financial-services GitHub repository tells Claude to avoid. In this layout E29 is revenue and E33 is gross profit.

**Fault 1: an operating expense on the wrong base.**

```
S&M: =E33*0.15
```

This S&M line takes 15% of gross profit. According to the skill, operating expenses scale with revenue, and tying them to gross profit produces unrealistic margin progression. The corrected line is:

```
S&M: =E29*0.15
```

**Fault 2: shifted row references in the free cash flow (FCF) section.**

```
D&A:  =E29*$E$34
CapEx: =E29*$E$41
```

The D&A formula should reference `$E$21` and the CapEx formula `$E$22`. The skill explains the cause as a sequence: the formulas were written first, headers were then inserted, the row references shifted, and the formulas ended up pointing at the wrong cells, which leads to #REF! errors. Correct versions read `=E29*$E$21` and `=E29*$E$22`. Prevention lies in locking the row layout first and writing formulas second.

**Fault 3: shortcuts in a sensitivity table**, the grid showing implied share price under different pairs of assumptions.

```
B97: =B88*(1+(0.096-0.116))
B105: =B88/(1+(E48-0.07))
```

B97 is a linear approximation and B105 is a division shortcut. Neither recalculates the DCF; each merely adjusts B88 with simple arithmetic, and the nonlinear relationships in the valuation make the outputs inaccurate. For a table of WACC (weighted average cost of capital) against terminal growth, the skill gives this structure for cell B88, with WACC in `$A88` and terminal growth in `B$87`:

```
=([SUM of PV FCFs using $A88 as discount rate] + [Terminal Value using B$87 as growth rate and $A88 as WACC] - [Net Debt]) / [Shares]
```